**Decision guide: picking a model for interleaved thinking on Google-managed Google Cloud or Anthropic-hosted Foundry**

Claude Models on Google Cloud (Google managed) and Microsoft Foundry (hosted on Anthropic) support interleaved thinking, meaning Claude's reasoning between tool calls, on the same models. These questions narrow the choice for an agent whose next step depends on what a tool returns.

*Do you want the feature without a beta?* Choose a model with the status Available on the Messages API:

| Family | Versions |
| --- | --- |
| Claude Fable | 5.2, 5.1, 5 |
| Claude Mythos | 5.2, 5.1, 5 |
| Claude Opus | 5.6, 5.5, 5, 4.8, 4.7, 4.6 |
| Claude Sonnet | 5.6, 5.5, 5, 4.6 |
| Claude Haiku | 5.5 |

*Does the agent have to stay on Claude Opus 4.5 or Claude Haiku 4.5?* Both platforms carry interleaved thinking for them through the Messages API, but as a beta. On these two models it works only when the request combines the beta with extended thinking, which is deprecated.

*Were you planning to use Managed Agents?* Neither platform has a Managed Agents entry for interleaved thinking. Support is listed for the Messages API only, and the same holds for Microsoft Foundry (hosted on Azure).

*Could the workload later move to Azure-hosted Foundry?* Then prefer a model that both Foundry lists share, such as Claude Opus 5.5 or Claude Sonnet 5.6. The Fable and Mythos models, Claude Opus 5.6, Claude Opus 4.7, Claude Opus 4.6 and Claude Sonnet 4.6 are on the Anthropic-hosted list but not the Azure-hosted one.